**Tool change on the final turn never reached the API (Ruby SDK)**

*I called `add_tools` while handling what turned out to be the last message of the run. I assumed the Anthropic Ruby SDK's beta tool runner would flush it, at least with the compaction I scheduled. Was it sent?*

It wasn't. With the `inline-tools-2026-09-15` beta, `#add_tools` and `#remove_tools` changes wait to go out as a message, and any changes still waiting when the run ends are never sent.

Compaction doesn't rescue them. `#compact_before_next_turn`, which uses the `compact-2026-09-04` beta, schedules a summary that replaces the runner's messages, and on the last turn the runner compacts and then stops. Even when it compacts after that last turn, the waiting tool changes are not sent.